# How a Managed Agents session reports its state

In the Claude API's Managed Agents beta, the List Events endpoint, `GET /v1/sessions/{session_id}/events`, returns a session's events. Four event types describe the status of the session as a whole, and each has an `id` and a `processed_at` timestamp.

- `session.status_running`: the session is active and the agent is working.
- `session.status_idle`: the agent has paused and is waiting for user input.
- `session.status_rescheduled`: the session is recovering from an error state and has been rescheduled for execution.
- `session.status_terminated`: the session has ended, because of either an error or completion.

An idle event also says why the agent paused. Its `stop_reason` is an object whose `type` is one of `end_turn`, `requires_action`, `retries_exhausted`, `budget_reached` or `refusal`.

Two of these reasons describe opposite endings of a turn. With `end_turn`, the agent finished naturally and is ready for the next user message. With `retries_exhausted`, the turn ended because repeated errors used up the retry budget, or because an error escalated to `retry_status: 'exhausted'`. Both arrive under the same event type, so the name `session.status_idle` alone does not show whether the turn succeeded.

Errors have their own event type, `session.error`, and some of them describe work that continued. An error of type `media_rejected_error` means that the agent went on without an image or document, because a model request was rejected for a cause that has no error type of its own. The image or document may be fine. The error object holds `event_id`, `content_index`, `message` and `retry_status`, and `event_id` and `content_index` can each be `null`.